Three deployment options sit on the whiteboard of a team building a sports-statistics agent on Claude Mythos 5.2: AWS, Google Cloud and Microsoft Foundry. The agent must budget its own tokens across long chains of tool calls. Task budgets supply that as a beta, advisory Messages API setting, `output_config.task_budget`, paired with the `task-budgets-2026-03-13` header. For Claude Mythos 5.2, Claude Mythos 5.1 and Claude Mythos 5, support covers the Claude API, Claude Models on Google Cloud (Anthropic managed and Google managed) and Microsoft Foundry (hosted on Anthropic). These Mythos models are not listed for task budgets on Claude Platform on AWS or on Microsoft Foundry (hosted on Azure). The team crosses off AWS and Azure-hosted Foundry, leaving Google Cloud and Anthropic-hosted Foundry among its cloud choices.